An in-house lawyer at a furniture maker has used the same drafting assistant for a while and wonders whether it will keep making assumptions about her practice without telling her. She uses the IP Counsel Plugin (ip-legal) from Anthropic's claude-for-legal repository, which bases its work on a practice profile, a plain-English document describing how her IP practice operates. It lives here:

```
~/.claude/plugins/config/claude-for-legal/ip-legal/CLAUDE.md
```

That profile is not fixed after setup. It gets better as she uses the plugin, because the plugin's skills, its individual workflows such as clearance or clause review, tell her when an output relied on a default that she should tune. Each such notice points her to something in the profile worth adjusting so that later drafts reflect her own positions.